**Field notes from a city transit agency's EFS application**

*Monday.* Our agency is applying on Claude Platform for Enterprise Frontier Safeguards (EFS), which is in beta. Each government agency applies separately, so we file for ourselves. I hold the Organization Admin role.

*Tuesday.* I compared our list with the one for an ordinary company. A company gives its legal name and addresses, registration country, number and date, its majority owner with any record of ownership, and at least one public figure with a source (revenue, valuation, funding raised or number of employees). As a public body we can leave out the figure, the owner and the registration details. In exchange we need a government web page that names us. Legal is confirming our name and addresses.

*Wednesday.* A colleague at the city-owned parking enterprise asked whether the shorter list applies to them. It doesn't remove registration details, because a government-owned or controlled enterprise, lab or fund still gives them, as does any separate legal entity. The state university has its own variant: an accreditation ID plus the government page, and it can skip the finance figure, majority owner and registration number. A private university would add the accreditation ID and skip only the registration number.

*Thursday.* I opened https://portal.anthropic.com/programs/efs-application and signed in with my Console account. Someone creating an account at this point would select **Company or organization**. I picked our organization, clicked **Start application** and followed the prompts. I had never verified my identity in the Verification Portal, so I needed my government ID and a selfie.

*Friday.* The portal asked us for a business check. I haven't started it, since a government agency should first ask its account team or contact Anthropic support. My message to support went out this morning.